**Q: I typed "ultracode" in a Claude Code prompt just to ask about it, and it kicked off a workflow. How do I stop that? And what's the `ultracode` setting, the same thing?**

They are separate controls. The keyword behavior comes from `workflowKeywordTriggerEnabled`, which lets the word `ultracode` in a prompt start a workflow. Set it to `false` to type the word without starting one:

```json
{
  "workflowKeywordTriggerEnabled": false
}
```

The `ultracode` setting does something broader: it has Claude plan a workflow for each substantive task without being asked. A related key, `workflowSizeGuideline`, sets the number of agents Claude aims for in dynamic workflows. All three keys can live in any Claude Code settings file, whether user, project, local or managed.